The Managed Agents session event stream is in beta, and its beta header is `managed-agents-2026-04-01`. The feature lets an application send events, stream responses, and interrupt or redirect a running session. Four platforms support it, each with beta status:

- Claude API
- Amazon Bedrock
- Claude Platform on AWS
- Claude Models on Google Cloud (Anthropic managed)